`allowUnsandboxedCommands` is a `bool` key in the Python Agent SDK's `SandboxSettings` that allows the model to request running commands outside the sandbox. It defaults to `True`. While it is `True`, the model can set `dangerouslyDisableSandbox` in a tool's input, and that request falls back to the permissions system. The example below overrides the default with `False`.

```python
from claude_agent_sdk import ClaudeAgentOptions

options = ClaudeAgentOptions(
    sandbox={"enabled": True, "allowUnsandboxedCommands": False}
)
```